A sixth-grade teacher runs everything through an old photocopier and wants students to plot points from −8 to 8 without cramped squares.

Anthropic's `k12-lesson-differentiation` skill sets rules for the math figures Claude draws with a Python script. The figures it lists as worth drawing this way are coordinate planes, number lines, grid or dot paper, bar and line charts, fraction bars, clock faces, labelled shapes, circles and angles.

They are drawn in black on white so that they photocopy. Grid cells are square and at least a quarter inch, which means his −8 to 8 plane needs about 4 inches. A number line that students mark runs most of the page's width. Any figure students plot or mark on is drawn blank, so the plane on his worksheet has no points on it yet.